"Automatically approve" became the default for Cowork scheduled tasks that Claude creates on a user's behalf in Claude Desktop v2.19675.0 (2026-10-01). With this setting, a task's runs use tools without asking first and pause only when something looks unsafe. The default took effect only where the user's organization allows it. It did not apply in third-party deployments where tasks run on the user's computer.